Twenty tools whose names start with `approvals_` and four whose names start with `planning_` add up to a list of 24. That is the tool list shown for the Adobe Workfront plugin in the Claude marketplace. The list opens with `approvals_find_document_version_by_name` and closes with `planning_create_workspace_from_template`, and every name in between uses one of those two prefixes.